Agent versioning in Claude Managed Agents (beta) gives one persisted agent a series of immutable versions, with each session pinned to one of them. It supports three practices: iterating on the agent, such as tweaking the prompt or adding a tool, without breaking sessions already running; rolling back a change that regresses; and A/B testing versions side by side. Calling `agents.create()` fresh on every run forfeits all three.